**I get the idea of agent memory in the abstract, but what have teams been doing with it in Claude Managed Agents?**

When Anthropic announced built-in memory for Claude Managed Agents in public beta, it reported three uses among teams: closing feedback loops, speeding up verification, and replacing custom retrieval infrastructure. It also named four companies. Netflix agents carried context across sessions, including corrections from a human mid-conversation. Rakuten's agents learned from every session to avoid repeating past mistakes. Wisedocs used cross-session memory in its document verification pipeline and reported verification that was 30% faster. Ando was building a workplace messaging platform and used memory instead of building memory infrastructure itself.